**Clearing space in `.claude/worktrees/`**

When `.claude/worktrees/` is filling up with directories from Claude Code background sessions (run through agent view, which is in research preview), the leftovers fall into two groups. Some directories are no longer recognized by git, so git won't show them and deleting them is up to you. The others are still known to git and can be cleaned up from the project directory: see them with `git worktree list`, then run `git worktree remove <path>` once for each leftover entry.